**Q: What stops an AI assistant from publishing or deleting something in Agility CMS by mistake?**

The Agility CMS MCP server, listed in the Claude marketplace, gates destructive actions. Publish and unpublish ask for explicit confirmation. Deletes go further and require typing `DELETE`.

Where those prompts appear depends on the client. On clients that support MCP elicitation, the confirmation prompts render in the user's own UI, so the AI assistant can't satisfy them on its own. The listing makes that last claim only for clients with elicitation support, so it is worth knowing whether yours has it before letting an assistant publish, unpublish or delete.